**Q: Quick curl to pull my org's IP allowlist? And are all the headers mandatory?**

This calls the Claude API's beta Get IP Allowlist endpoint:

```bash
curl https://api.anthropic.com/v1/organizations/ip_allowlist \
    -H 'anthropic-version: 2026-10-21' \
    -H 'anthropic-beta: admin-ip-allowlist-2026-10-22' \
    -H "Authorization: Bearer $ANTHROPIC_API_KEY"
```

The `anthropic-version` header is optional. The `anthropic-beta` header is required, and leaving it out produces a `404`. Set `ANTHROPIC_API_KEY` to a credential the endpoint accepts, such as an Admin API key in a Claude Console organization, or an organization-level Admin API key with the `read:ip_allowlist` scope in Claude Enterprise. The endpoint isn't available to organizations managed through a cloud provider.